Halting a flagged Claude Managed Agents agent during a risk detection investigation has a cost that resuming won't reverse: the sandboxes of all its sessions end and do not come back. The same action stops the sessions that are running and prevents any new ones from beginning. All of this follows from pausing the agent, done by clicking **Pause agent** and confirming.